A shopping agent whose orders or policy content are not yet wired, or do not exist, cannot index its customer-care flow, and purchase-research depends on its opening tool, `search_policies`, in the same way. The rule is that any flow calling tools on an unwired or absent system is left out of the index. Copying is not reduced by this: all five of a role's flows are copied even when a first version indexes fewer, and the default indexes every one. `/scaffold-commerce-agent` in the commerce-builder plugin applies this rule.